A museum's audio-guide team filed an internal bug: they marked the exhibition catalog for reuse in all 2,000 script-writing requests of one bulk job, yet the bill fell by less than their spreadsheet promised. The spreadsheet assumed that the first request would store the catalog and the other 1,999 would read it.

That assumption doesn't hold on the Message Batches API. Prompt caching works in batches, but the requests are processed asynchronously and concurrently, each one independently. For that reason cache hits are offered on a best-effort basis, without a guarantee. Caching potentially reduces a batch's cost and processing time, and typical hit rates run from 30 percent to 98 percent depending on traffic patterns.

The team can improve its odds. Each request should carry identical `cache_control` blocks and share as much cached content as possible, and requests should flow steadily so that entries don't outlive their 5-minute lifetime unused.